Claude Platform on AWS serves the beta Run Deployment Now endpoint at a regional host, and the curl request is signed with `--aws-sigv4` and AWS keys passed in `--user`:

```bash
curl https://aws-external-anthropic.$AWS_REGION.api.aws/v1/deployments/$DEPLOYMENT_ID/run \
    -X POST \
    -H 'anthropic-version: 2026-10-21' \
    -H 'anthropic-beta: managed-agents-2026-04-01' \
    --aws-sigv4 "aws:amz:$AWS_REGION:aws-external-anthropic" \
    --user "$AWS_ACCESS_KEY_ID:$AWS_SECRET_ACCESS_KEY" \
    -H "x-amz-security-token: $AWS_SESSION_TOKEN" \
    -H "anthropic-workspace-id: $ANTHROPIC_AWS_WORKSPACE_ID"
```

The session token goes in `x-amz-security-token`, and the workspace identifier goes in `anthropic-workspace-id`.